Waiting shows up in two places when you talk to a Claude Managed Agents agent. Tool calls take time to run, and response text takes time to generate. To have the agent continue its work and answer your messages while tool calls are in progress, use async tools. To see the response text as a live preview on the session event stream while the model is still producing it, use event deltas.